**Is there an API call that shows all the access groups in our Claude Enterprise tenant?**

*I'm new to administering our Claude setup. I'd like to pull the list of groups from a script. Does the Claude API have something for that?*

Yes. The call is List RBAC Groups, which sits in the beta organization part of the Claude API. Send a `GET` request to `/v1/organizations/rbac_groups`, and the response lists the RBAC Groups in your Claude Enterprise tenant.

```bash
curl https://api.anthropic.com/v1/organizations/rbac_groups \
    -H 'anthropic-version: 2026-10-21' \
    -H "Authorization: Bearer $ANTHROPIC_API_KEY"
```

One condition matters before you write the script: the RBAC Groups API is available only to Claude Enterprise organizations. If your organization isn't on Claude Enterprise, this endpoint isn't available to you.